One request, its printed answer and a clean exit take three steps in Python with Claude Managed Agents (beta), given an SDK `client` and an existing `session`. Listening comes before sending, so the send call is nested inside the stream's `with` block. Iterating the stream then yields events: `agent.message` holds the reply text, while an idle session or an error ends the loop. The two methods are `client.beta.sessions.events.stream` and `client.beta.sessions.events.send`.

```python
task = {
    "type": "user.message",
    "content": [{"type": "text", "text": "Explain what utils.py does"}],
}

with client.beta.sessions.events.stream(session.id) as stream:
    client.beta.sessions.events.send(session.id, events=[task])

    for event in stream:
        if event.type == "agent.message":
            for block in event.content:
                if block.type == "text":
                    print(block.text, end="")
        elif event.type in ("session.status_idle", "session.error"):
            break
```